**I called `/v1/models` and only got 20 models back. Is that everything, or is there a page 2?**

Twenty is just the default page size. On the Claude API's List Models endpoint (`GET /v1/models`), the `limit` query parameter controls how many items come back per page; it defaults to `20` and accepts values from `1` to `1000`. Paging uses cursors, which are object IDs marking a position in the list. Pass `after_id` to get the page immediately following that object, or `before_id` to get the page immediately preceding it. The response's `last_id` works as the next `after_id`, and `has_more` says whether more results exist.

```bash
curl "https://api.anthropic.com/v1/models?limit=100" \
    -H 'anthropic-version: 2026-10-21' \
    -H "Authorization: Bearer $ANTHROPIC_API_KEY"
```